A hiking app reads Claude's answers aloud through a speech engine as they arrive. All-day conversations get long, so the developer wants older turns condensed automatically, without the voice ever reciting that condensed history.

Threshold compaction (Messages API, beta `compact-2026-01-12`) writes a summary when input reaches a token trigger, 150,000 by default. In the Python SDK, the handler branches on `event.type`, then on the block or delta type:

```python
client = anthropic.Anthropic()
messages = [{"role": "user", "content": "What birds live near this ridge?"}]

with client.beta.messages.stream(
    betas=["compact-2026-01-12"],
    model="claude-opus-5-6",
    max_tokens=16000,
    messages=messages,
    context_management={"edits": [{"type": "compact_20260112"}]},
) as stream:
    for event in stream:
        match event.type:
            case "content_block_start":
                if event.content_block.type == "compaction":
                    print("Compaction started...")
            case "content_block_delta":
                if event.delta.type == "text_delta":
                    print(event.delta.text, end="", flush=True)
```

At block start, `event.content_block.type` is `"compaction"` or `"text"`. For deltas, `event.delta.type` is `"compaction_delta"` or `"text_delta"`. The speech call belongs where the `text_delta` branch prints.